**Release checklist: inspecting a light Claude button in the browser**

Use this list to compare a rendered light Claude button, for sign-in with Claude or for Linked billing, with its required design. The button is part of Claude Platform OAuth, a Beta Service that can change and might not suit production use. The measurements assume the default 14-pixel font size on a page whose root font size is 16 pixels.

1. **Height and padding.** The button is 40 pixels high. Padding is 8 pixels at the top and bottom and 12 pixels on the left and right.
2. **Edges.** The corner radius is 8 pixels, and the border is 1 pixel of `#87867F`.
3. **Logo.** It measures 20 by 20 pixels, is filled with `#D97757`, and sits 10 pixels from the words.
4. **Words.** The text is 14 pixels at weight 500, in the system's sans-serif font, colored `#141413`.
5. **Background.** It is `#FFFFFF` at rest and turns `#F5F4ED` on hover.
6. **Focus.** When `:focus-visible` applies, the button shows a 2-pixel outline in the text color, offset 2 pixels from the button. A 2-pixel ring in the fill color surrounds the button.

The focus check corresponds to this rule in the button's CSS:

```css
.claude-button:focus-visible {
  outline: 2px solid var(--claude-button-text);
  outline-offset: 2px;
  box-shadow: 0 0 0 2px var(--claude-button-fill);
}
```

When a value differs, look for a rule from your own style sheet among the styles applied to the element. A selector such as `.nav a` can override the button's styles. The fix belongs in that rule: rewrite it so that it skips elements carrying the `claude-button` class, then run the list again.